**Questions and answers for a Google Cloud team considering agents built on Claude**

These answers follow Anthropic's description of Claude Models on Google Cloud (Anthropic managed), given on its page for the webinar "Build Agents with the Claude Platform on Google Cloud."

*What can agents built with this offering do?*
Anthropic says they can work with files, run code, use skills and handle long-running tasks. All of this happens from the Google Cloud account that the team already runs.

*Which credentials does the team use?*
It uses the Google Cloud IAM (Identity and Access Management) credentials that it already has.

*Where does the usage get billed?*
Usage is billed on a single Google Cloud invoice, and it draws down the team's Google Cloud commitment.

*When was the webinar scheduled, and who was hosting it?*
Anthropic and Google Cloud set it for 10:00–11:00 AM PT on November 17, 2026.

*What was the session meant to show?*
The plan was to build an agent step-by-step in front of attendees and to show how setup and governance work in a Google Cloud project. Questions were to be answered live in the chat.

*Which features were listed for building the agent?*
Four were named: code execution, the Files API, Agent Skills and the Advisor tool.

*Did the agenda address cost?*
It did. One listed topic was managing cost and performance with prompt caching and batch processing. Another was getting started with existing IAM credentials, with usage billed on the Google Cloud invoice and drawn down from the commitment.